**Checking an Electron app's onboarding without a test harness**

To verify that onboarding works in a local Electron app, a developer can skip writing a Playwright config or building a harness. Pointing Claude at the app and saying "test the onboarding flow" leads it to launch the app, click through the signup, and screenshot every step along the way. What makes this possible is computer use in the Claude Code CLI. It is a public beta for Team and Enterprise plans, is also offered on Pro, Max, and Ultra, and needs an interactive session on macOS 14 or newer.